CourtListener, Descrybe and Courtroom5 are default connectors in Anthropic's Claude for Legal plugin suite, meaning they appear in a plugin's default `.mcp.json`. According to CONNECTORS.md, CourtListener ships with four plugins: legal-clinic, ip-legal, litigation-legal and law-student. Descrybe ships with three of those, namely legal-clinic, ip-legal and law-student. Courtroom5 ships with legal-clinic only.